A graduate student has finished adding login checks to her lab's unit-conversion tools and saved everything in `server.py`. Now she wants it listening on her laptop at an address that a client can connect to.

The OAuth flow in the Model Context Protocol (MCP) is for HTTP-based transports, so a protected MCP Python SDK server runs over Streamable HTTP. With `mcp` as her `MCPServer` instance, the end of the file selects that transport and port 3000:

```python
if __name__ == "__main__":
    mcp.run(transport="streamable-http", port=3000)
```

She starts it from a terminal:

```bash
python server.py
```

Clients connect to `http://localhost:3000/mcp`. If her verifier fetches the authorization server's metadata at startup, the process exits when that server can't be reached. Servers that use the stdio transport should retrieve credentials from the environment instead.